**Supplying a setting to a plugin's monitor script**

Reading from a config file inside the script is the way to give a Claude Code plugin's monitor a configurable value. Putting the value on the monitor's command line through a plugin option does not work, because a shell would receive the substituted string and could run `$(...)`, backticks, or `;` as code. If a monitor such as `deploy-status` won't start and the message says it "references ${user_config.*} in its command", drop that `${user_config.KEY}` reference and switch to the config file.